**Two questions asked of every MCP tunnel artifact**

Is the signature valid, and does the provenance check out? A Claude Enterprise MCP tunnel release must answer both for its chart and both images. With cosign 3 or later, the bash below answers them for the client image: `cosign verify` handles the signature, and `cosign verify-attestation --type slsaprovenance1` handles provenance.

```bash
set -- \
  --certificate-identity-regexp '^https://github\.com/anthropics/(mcp-gateway|tunnel)/\.github/workflows/publish\.yml@refs/heads/main$' \
  --certificate-oidc-issuer https://token.actions.githubusercontent.com
REF=us-docker.pkg.dev/anthropic-public-registry/images/tunnel-client@<client-digest>
cosign verify "$@" "$REF"
cosign verify-attestation --type slsaprovenance1 "$@" "$REF"
```

Repeat the pair for `us-docker.pkg.dev/anthropic-public-registry/charts/tunnel@<chart-digest>` and `us-docker.pkg.dev/anthropic-public-registry/images/tunnel-gateway@<gateway-digest>`.